**Is there a model where Managed Agents agent definitions are already out of beta?**

*I'm choosing a model for an agent and would like one where this feature has left beta. Would an older model such as `claude-opus-4-6` get me that?*

No. Agent configurations in Claude Managed Agents are in beta on every model, so switching between `claude-opus-4-6`, `claude-opus-5-6` or any other supported Claude model doesn't change the status. An agent configuration is the reusable, versioned definition that bundles a model, system prompt, tools, MCP servers and skills, and that you reference by ID when you start a session. The Python SDK reflects the beta status in its namespace, as in this call that lists an existing agent's versions:

```python
for version in client.beta.agents.versions.list(agent.id):
    print(f"Version {version.version}: {version.updated_at.isoformat()}")
```